**Thinking modes by Claude model group: a reference table with commentary**

A Claude API request names its thinking mode in `thinking.type`. The value `"enabled"` selects extended thinking, which takes a fixed budget in `budget_tokens`. The value `"adaptive"` selects adaptive thinking, which is steered by `output_config.effort`. The models below fall into three groups according to which mode they take.

| Models | Extended thinking | Adaptive thinking | Return to a budget after migrating |
| --- | --- | --- | --- |
| Claude Haiku 4.5, Claude Opus 4.5 | The only mode | Not available | Not applicable |
| Claude Opus 4.6, Claude Sonnet 4.6 | Works, deprecated | Available | Possible |
| Claude 4.7 and later, such as Claude Opus 5.6 | 400 error | The migration target | Not possible |

The first group is the case that a fixed budget is meant for: adaptive thinking isn't available. Requests to Claude Haiku 4.5 and Claude Opus 4.5 keep `budget_tokens` until the application moves to a model that has adaptive thinking. Claude Opus 4.5 is itself a deprecated model, with a retirement date and a replacement.

The middle group is the only one of the three where both values are valid. A developer on Claude Opus 4.6 or Claude Sonnet 4.6 can switch to `"adaptive"` and later reverse the decision by putting the budget back. The budget goes back between turns, and the request that follows misses the prompt cache.

In the last group, `"enabled"` is refused with a 400 error, so a migration to adaptive thinking is permanent for as long as the application calls one of these models. Code that falls back to `budget_tokens` on Claude Sonnet 4.6 stops working once the model is Claude Opus 5.6.